The daily-production-report skill in the Claude for Manufacturing plugin checks that run time is not greater than planned production time before it reports OEE. Planned production time is a per-site configured definition: scheduled shift hours minus whatever the plant excludes. It is the denominator of availability:

```
Availability = run time / planned production time
```

The skill's OEE reference says that run time exceeding planned production time usually means unscheduled overtime, and it tells Claude to report it.